Some Claude models have no fallback models at all, so the server has nowhere to send their refused requests. Claude Haiku 5.5 is an example: the application should omit `fallbacks` and perform any retry itself. If the list is left in, the server-side fallback beta on the Claude API answers with status 400 and this text:

```text
'{model}' does not support the `fallbacks` parameter.
```